Two developers at an invoicing startup split their work: one owns the web dashboard, the other owns the company's connector in Claude. Both want customers to log in with a Claude account, and each has put "register our own app" on a task list.

One of those tasks can be deleted. For Sign in with Claude, a beta feature of Claude Platform, the startup registers a single OAuth app for its product and gets that app's client ID. The connector and the product both use that same app.

So the pair should register the invoicing product once and share the registration. The dashboard's login page and the connector's sign-up then rest on one OAuth app, and a customer's account works from either place.